The thinking-block count is a precondition of the kept-thinking test for Claude API compaction (beta, header `compact-2026-09-04`). At least one turn left out of the summary must contain a `thinking` block. In Python, where `second` is the Claude Fable 5.1 response that stays as the kept turn:

```python
thinking_blocks = sum(block.type == "thinking" for block in second.content)
print(f"Thinking blocks in the kept turn: {thinking_blocks}")
```

A passing run, which also prints the number of `input_transformations` entries from the follow-up request, looks like this:

```text
Thinking blocks in the kept turn: 1
Dropped thinking blocks: 0
```